# Reference card: `jq` filters for Claude Messages API responses

Keep this card next to any bash script that calls the Claude Messages API with cURL and no streaming. `jq` is a command-line JSON processor, and it is the tool to use on these responses. Avoid `grep` and `sed`: a JSON string can hold any character, so regex parsing breaks on quotes, escapes or multi-line content.

Every filter assumes that the JSON has been captured in a variable:

```bash
response=$(curl -s https://api.anthropic.com/v1/messages \
  -H "Content-Type: application/json" \
  -H "x-api-key: $ANTHROPIC_API_KEY" \
  -H "anthropic-version: 2026-10-21" \
  -d '{"model":"claude-opus-5-6","max_tokens":16000,"messages":[{"role":"user","content":"Hello"}]}')
```

**First text block.** The `-r` flag prints the value without its JSON quotes.

```bash
echo "$response" | jq -r 'first(.content[] | select(.type == "text")).text'
```

**Every text block.** `content` is an array of blocks rather than a string, so the filter walks the array and keeps the blocks whose `type` is `"text"`.

```bash
echo "$response" | jq -r '.content[] | select(.type == "text") | .text'
```

**Token counts.** Input and output counts are separate fields of the `usage` object.

```bash
input_tokens=$(echo "$response" | jq -r '.usage.input_tokens')
output_tokens=$(echo "$response" | jq -r '.usage.output_tokens')
```

**Stop reason.** `stop_reason` is at the top level of the response, and a tool-use loop checks this field.

```bash
stop_reason=$(echo "$response" | jq -r '.stop_reason')
```

The two text filters differ in how much they return. The `first(...)` form yields one block's text, while the other prints the text of each text block in the array.